**Five misconceptions about the Claude API's move to P-384 certificates**

*"Every client has to be rebuilt."* The TLS certificates of `api.anthropic.com`, `platform.claude.com`, and `claude.ai` are switching to keys on the P-384 curve, and most clients keep working untouched. The work to do now is to confirm that your client or proxy supports P-384.

*"My certificate pin can stay."* A pin makes a client trust one specific certificate. Pins on the leaf certificate or on an intermediate certificate for these three hosts should be removed.

*"The docs page opened on my laptop, so production is fine."* The address `https://code.claude.com/docs` uses P-384, which makes it a suitable test target. The test calls for the client, the proxy, and the TLS settings that carry your Claude traffic, so a request sent some other way doesn't answer the question. A handshake that ends in an error like `wrong curve` means that a change is needed.

*"The two fixes are equally good."* A client that fails the handshake can enable TLS 1.3 or enable the P-384 curve, which is named `secp384r1`. TLS 1.3 is the recommended choice, and the Claude API will require TLS 1.3 in the future. When requests travel through a proxy or gateway, whichever fix you pick belongs on its outgoing connections.

*"I should switch off the older settings while I'm there."* The change should only add support. TLS versions and curves that are enabled today should stay enabled, because disabling them can break connections.